**Design note: how our service treats minor releases of the Anthropic Python SDK**

*Context.* Our backend calls the Claude API through the `anthropic` package, the Anthropic Python SDK. We need a rule for how much review a minor release gets before we adopt it.

*What the package promises.* It generally follows SemVer (Semantic Versioning 2.0.0), the convention in which backward-incompatible changes call for a new major number. The word "generally" matters, because certain backward-incompatible changes may be released as minor versions. There are three kinds:

| Kind of change allowed in a minor version | What we do about it |
| --- | --- |
| It only affects static types and doesn't break runtime behavior | Run static type checks on the upgrade branch, since annotations may need edits even though the code runs as before |
| It changes library internals that are technically public but not intended or documented for external use | Import only documented parts of the package |
| It isn't expected to impact the vast majority of users in practice | Run the full test suite, with attention to any unusual usage of ours |

*Decision.* A minor release of `anthropic` goes through type checks and tests like any other dependency change, and we don't merge it on the strength of its version number alone.

*Reasoning.* The third exception is a judgment about most users, so a team with an uncommon usage pattern can fall in the minority it affects. The second exception means that being able to import a name from the package doesn't make that name stable across minor releases. The first exception leaves runtime behavior intact, so it shows up in type checking and not as a change in how requests run.